**Q: I'm partway into setting up ip-legal and it wants our open source policy, which I don't have handy. What are my options, and will it move on without me?**

You have three options for any upload or seed document in the ip-legal plugin's cold-start interview, part of Anthropic's claude-for-legal repository: paste the contents, share a file path, or say "skip for now." If you skip, the gap is flagged in your practice profile, the configuration file the interview writes, so you can fill it later.

The cold-start-interview skill also instructs Claude not to run ahead of you. When a question needs more than a quick tap, Claude is to say explicitly, "This one needs a typed answer — I'll wait," and hold the next question until you respond. It is told to wait after asking for documents as well.